Subagents let a Claude API agent hand a sub-task to a cheaper model without disturbing its prompt cache. The main loop stays on one model throughout, and the spawned subagent runs the sub-task on the cheaper one. The alternative, switching the main loop's model mid-session, invalidates the cache. On Managed Agents, a subagent of this kind is set up as a `multiagent` roster entry.